**Linked accounts and stored Claude Fable 5.2 conversations**

The account that produced a conversation, or an account linked to it, is the one to use when replaying a stored Claude Fable 5.2 conversation. The Claude API drops Claude Fable 5.2 thinking blocks, the content blocks that carry the model's reasoning, when another account produced them. Check this while migrating from Claude Opus 5 if your system saves conversations under one account and sends them again through a different one.